**When no standard MCP scheme fits**

An MCP server sometimes exposes application-specific data that isn't directly fetchable from the web, doesn't behave like a filesystem and has nothing to do with Git. Each such resource still needs a unique URI. The Model Context Protocol (version 2026-07-28) lets the implementer define a scheme of their own for this. Conformance to RFC 3986 is mandatory for that new scheme, and its design has to consider what the specification advises about `https://`, `file://` and `git://`. MCP calls these custom URI schemes.